**We're building an MCP server around our repositories. Do we have to make up our own URI scheme for version-controlled content?**

No, there is already a standard one. The Model Context Protocol (MCP) specification version 2026-07-28 lists `git://` among its common URI schemes for resources, and its purpose is Git version control integration. Resources are the data, each identified by a URI, that an MCP server shares as context for language models.

The other two standard schemes cover different cases: `https://` is for web content the client can fetch on its own, and `file://` is for filesystem-like resources. The list is not exhaustive, so you may still define a custom scheme if you prefer, as long as it follows RFC 3986.